**When the Managed Agents grader says the work needs revision, I have to send the agent another message to make it retry, don't I?**

You don't. In Claude Managed Agents (beta), an outcome runs an iterate, grade and revise loop against your rubric, and the harness drives it. When a `span.outcome_evaluation_end` event has `result` set to `needs_revision`, the agent starts another iteration, with the grader's per-criterion gaps fed back to it. Leave out "keep going" prompts.

The `satisfied` result works differently. It is terminal for that outcome, and the session goes `idle`. Your client should therefore keep listening after `needs_revision` and treat `satisfied` as the signal that this outcome has finished.